Establishing that a checkpoint (a signed summary of an Access Transparency log) really came from Anthropic's log comes down to who signed it. A signature by a key listed in Anthropic's published key fingerprints proves that provenance. The public keys themselves are delivered in-band: the beta transparency log on the Compliance API has a verifier keys endpoint that returns the keys used to sign checkpoints.